**Giving Claude an organization's preferences from the start**

To have Claude understand an organization and its preferences from the first day, a legal team can supply its playbooks and guidelines. Fitting Claude to an industry is the job of legal plugins, bundles that bring tools, skills and integrations together. Both options belong to Claude for legal teams, which Anthropic says it built with input from three groups: legal tech partners, law firms and in-house teams.